**How `canceled` differs from `expired`**

`canceled` and `expired`, as result types of the Claude Message Batches API, share two properties: the request was never sent to the model, and you aren't billed for it. Only the cause separates them.

| Result type | Cause |
| --- | --- |
| `canceled` | The user canceled the batch before the request could be sent |
| `expired` | The batch reached its 24-hour expiration before the request could be sent |

Both labels apply to individual requests inside a Message Batch, a group of Messages requests processed asynchronously.